**Reading who members can share Claude skills with**

To learn whether members may share skills with everyone in their organization, first check whether the Claude Compliance API's effective settings (`GET /v1/compliance/organizations/{organization_id}/settings`) include `claude_ai_skill_publish_policy`, since that setting is the one to rely on when present. Otherwise, organization-wide sharing is answered by `org_wide_skill_sharing_enabled`. Sharing skills and plugins with particular individuals is a narrower permission with its own true-or-false entry, `skill_sharing_enabled`.